**Claude Tag connectors can exceed a user's own access**

A Claude Tag connector, attached to a Slack channel by an admin, runs on the account the admin set up for Claude in the service. If that connector can open a document that a particular user's account cannot, Claude can still read and summarize the document in that channel when the user asks. The user's own permissions don't restrict what the channel's connector reaches.